Most nights, the batch of non-streaming jobs behind a comic-script editing tool finishes cleanly. The failures share a pattern: the first Claude model declines, the backup attempt starts, and a 400 error naming one request field comes back.

Client-side fallback, the beta SDK middleware that retries refusals on listed models, sends the original request's settings along with the retry. The fallback model might not accept all of them.

The fix belongs on the fallback entry, the item in the list that describes the backup model. The developer reads which field the error names, then gives that field another value on the entry, or sets it to `null` to remove it.

A `thread_fingerprint_mismatch` error is a separate case, with its own procedure for message threads. Streaming also changes things: there, the TypeScript, C#, Java and Ruby SDKs apply only `model` and `speed` from an entry.